Code with Claude is an Anthropic event designed for software developers, engineers and technical leaders who are building with AI. Anthropic says the sessions are tailored to different levels, so that a person just getting started with Claude and an experienced builder will each find sessions that suit them.